Priya, a frontend developer, has signed up for a hands-on session on building agent apps and wants to know how much she will have to write herself. In the Deal Desk workshop for Claude Managed Agents, the answer is the server routes only. She works in `production-ready-agent/starter` in Anthropic's cwc-workshops GitHub repository, the app that participants build during the workshop. Deal Desk is a chat interface over a multi-agent M&A research team that works on fictitious companies. Its UI, event reducer, agent definitions and provisioning scripts arrive finished. The route handlers in `app/api/` are stubbed with seven TODOs, which she fills in one at a time while watching more of the app start working. Once setup from the root README is done, she starts it like this:

```bash
bun install && bun dev
# open http://localhost:3000
```